Cross-organization keys, owned by an organization other than the session's, get 403 on three further groups of Claude API requests from a `limited` cloud sandbox in Claude Managed Agents (beta). The first is requests for agents, sessions, environments or deployments beyond the ones that fail for every key, reads included. The second is reading or archiving vaults or vault credentials. The third is reading memory stores, memories or memory versions. All three are introduced in stages from December 14, 2026.